**Q: I'm new to all of this. What are the MCP Financial Services Interest Group meetings for? Is it where protocol changes get decided?**

They are an open industry forum. Meetings of the Financial Services Interest Group (FSIG), part of the Model Context Protocol (MCP) community, serve three purposes: sharing common problems, exchanging experience with existing MCP capabilities, and helping participants find relevant Working Groups and opportunities to contribute. Technical decision-making on standards-track protocol changes stays with Working Groups, and FSIG does not substitute for that role. If you arrive with an interoperability problem, you can hear how others have approached it with what MCP already offers and learn which Working Group covers the area if a protocol gap remains.